How many eval runs does it take to prove that a history-handling fix worked? The developer of a crossword-hint app on Claude Sonnet 5.5 has penciled in three. The fix concerns preserved thinking, where the Claude API verifies that nothing before a replayed thinking block has changed, then drops the reasoning (`drop_block`) or fails the request (`error`) on a mismatch.

Under the three-arm protocol, only two runs are new: Arm 2, the unfixed harness with `drop_block` set in the eval runner's configuration (never in production code), and Arm 3, the fixed harness with `drop_block`. Arm 1 reuses the score that the eval already holds for today's harness.

The reuse has one condition. That score is a clean baseline only if the earlier runs got no 400s from the preserved-thinking check, so the developer looks through those runs for such errors before trusting it.